**Claude's justifications for moderation decisions**

Claude can generate detailed and coherent justifications for the content moderation decisions it makes. An application can use these to give users or regulators a clear explanation of why a decision was reached. Such transparency is important for building trust and for ensuring accountability in moderation practices. Needing interpretable reasoning of this kind is a key indicator for choosing Claude over a traditional ML or rules-based approach.